**Q: Round 2 of my Claude eval just finished and I want the HTML refreshed. What do I run, and on which folder?**

In the `/claude-api hillclimb` loop, where a Claude-powered app is changed and re-scored against a fixed eval round after round, the report gets regenerated every round. Point the report builder at the flow directory, `.claude/hillclimb/<flow>/`, using `node` or `bun`.

Which builder depends on what is on disk. If `shared/evals/report/build-report.mjs` (the full viewer) exists, use it. If it doesn't, use `shared/evals/report/build-report-lite.mjs`. Both paths start from the claude-api skill's base directory, shown here as `<skill-base>`:

```
node <skill-base>/shared/evals/report/build-report.mjs .claude/hillclimb/<flow>/
```

Wait until the round's eval runner has exited before running it.